**The Claude Tag intro message**

The intro is a short message that Claude Tag posts on its own when a person first invites Claude to a Slack channel. Claude reads the channel's history and suggests a few tasks it could pick up. The intro doesn't post in three cases: when a bot adds Claude, when the channel is org-shared, and when the channel already has memory.